**Effort and tokens compared: Claude Opus 4.7 and the Claude 4.6 models**

Anthropic ran each thinking effort level (the setting that governs how deeply Claude reasons before acting) on a suite of end-to-end UI automation tasks covering desktop applications, browsers and multi-application workflows. It reported the results on May 13, 2026, in "Best practices for computer and browser use with Claude". The two generations showed the same general shape at different points on the effort scale.

| Question | Claude Opus 4.7 | Claude 4.6 models |
|---|---|---|
| Which level came close to the highest success rate? | High | Medium |
| What did that level cost? | Roughly half the output tokens of max | Roughly half the output tokens of high |
| What happened above it? | Max used more tokens and gave the best score | Performance somewhat plateaued |

Across generations, Anthropic found that Opus 4.7 beat every 4.6 family model on the OSWorld Verified benchmark when token usage and effort settings were equivalent. Opus 4.7 at low effort scored similarly to Claude Sonnet 4.6 at max while spending about one tenth of the tokens per task. Measured against Claude Opus 4.6, its low, medium and high settings consumed approximately the same number of tokens and improved the OSWorld score.

Two findings were reported for the 4.6 models specifically. The first concerned retries: once tasks could be attempted again, medium and high ended at the same success rate. The second concerned the bottom of the scale. Low effort produced fewer total output tokens than turning thinking off altogether, because the model made fewer mistakes and needed fewer retry cycles, and its accuracy matched or slightly exceeded the no-thinking result.